Messages API calls on Claude Platform each work the same way: a conversation goes in, and Claude's next message comes out. If that next message is a tool call, the answer has not been written yet, so a question needing one tool call spans two requests. Responsibility for the second request lies with the developer's code, which assembles it using the first response.